**I'm digging through the history of the Claude Code SDK. When did it get tool confirmation, sessions and a way to cancel a request?**

Those came in three steps. In Claude Code 1.0.59, the SDK added tool confirmation support through the `canUseTool` callback, and it also began to allow specifying env for the spawned process. Version 1.0.77 brought session support together with permission denial tracking. Request cancellation support arrived in 1.0.82, the release that also gave the SDK a new `additionalDirectories` option to search custom paths. In order, that is tool confirmation in 1.0.59, sessions in 1.0.77 and cancellation in 1.0.82.